A response within 2 business days, followed by resolution at normal pace, is the service-level (SLA) expectation for the least pressing support tickets. This group includes general or how-to questions, enhancement ideas and feature requests, problems that already have a simple documented solution, and cosmetic or UI flaws that leave functionality intact. Anthropic's customer-support plugin, through its ticket-triage skill, treats these as minor inconveniences and assigns them P4, the Low priority.